**Q: Running the single-agent-loop-kit support-desk runbook, I'm tempted to approve a couple of Claude Code's check-ins at once to save time. Any harm? And what if it doesn't stop?**

The support-desk runbook in anthropics/single-agent-loop-kit advises against batching. A check-in is a stop where Claude Code reports what it found, makes a recommendation and asks one question, and each one should be answered on its own. The runbook's reason is that approving two stops in one message means you never read the first.

If Claude Code runs past a stop, say "stop and give me the check-in for the last step".

Should you carry on past the fold, expect one check-in per change, which makes four in all for this example's worklist.